Long marathon training plans sometimes get cut off in a coaching app's agent, which runs `claude-sonnet-5` with a stronger model on call. The developer's shortcut is to post the same history again, half-finished reply last, hoping the model picks up where it stopped.

That request ends on an assistant turn, which makes it a prefill, and Claude 4.6 and later models reject prefills. In a loop around the advisor tool (beta on the Messages API, header `advisor-tool-2026-03-01`), a `max_tokens` stop has two remedies. Remove the truncated assistant turn from `messages` and retry with a higher `max_tokens`. Or, only when the turn has no `tool_use` block, keep it and continue with a new user message. In Python, after the turn was appended:

```python
if response.stop_reason == "max_tokens":
    if any(block.type == "tool_use" for block in response.content):
        messages.pop()  # drop it, then retry with a higher max_tokens
    else:
        messages.append({"role": "user", "content": "Continue the plan."})
```

Dropping and retrying also works for turns without a `tool_use` block.